A startup building a pull-request generator keeps a spreadsheet that ranks Claude models by price per million tokens. Anything with double the token price is crossed out.

Per-token price lists do not predict which model is cheaper on the Claude API. The unit that matters is cost per completed task, measured on the product's own traffic, because a pricier model may finish in fewer turns while a cheap failure bills its tokens and then the retry. The candidate list should include the larger model at reduced effort.

One Anthropic coding subset shows how narrow the gap can be. A model with twice the token prices of the tier below it, run at `low` effort, matched that lower model at its default effort for about 7% more per solved task. The startup should run each candidate and effort level on real tickets, then rank by spend per solved task.